HTTP error statuses 408, 429, and 5xx on a Claude API OpenTelemetry destination likely mean that the receiving endpoint was overloaded, limited the rate of requests, or had an error. Other client errors read differently. A 4xx status that isn't 401, 403, 404, 408, or 429 likely means the endpoint refused the span delivery, for example because of the request's size or format.